**Q: We do our agent's work on a separate branch of the repo. Can a deployment managed with the Anthropic Terraform provider start from that branch, and what does it use if I say nothing?**

It can, through `resources.github_repository.checkout` on the `anthropic_beta_deployment` resource. That attribute selects the branch or commit to check out, using a nested `branch` or `commit` attribute. For a branch, set `branch.name` to the branch name; for a commit, `commit.sha` takes the full commit SHA. When `checkout` is omitted, the repository's default branch is checked out.

```terraform
github_repository = {
  url = var.repository_url
  checkout = {
    branch = { name = var.branch_name }
  }
}
```